**Is there a way to confirm in the Console that one specific person still has an active Claude link to my OAuth app?**

Yes, by matching IDs across two tabs. You need the Admin role.

1. In the Claude Console, open your app from the OAuth apps page, `https://platform.claude.com/customers/oauth-apps`.
2. On **User events**, get the user's **Connection ID**.
3. On **Overview**, look for that ID under **Linked customers**.

The detour is needed because **Linked customers** lists active connections of every type, but the row for a sign-in connection (the lasting link to a user's Claude account) doesn't name the user. Finding the ID there means the connection is active. Signing in with Claude is a Beta Service and can change.